**I set `limit=20` on the per-user usage report and grouped by model, expecting 20 users. I got far fewer distinct people. Why?**

The `limit` parameter counts rows, and rows aren't always users. On the legacy Claude Enterprise endpoint `GET /v1/organizations/analytics/user_usage_report`, `limit` sets rows per page (1 to 1000, default 20) and bounds (actor × time bucket × dimension) rows, where the actor is the user. With `group_by[]` or `bucket_width` present, one user can take up several rows of a page.

Raise `limit` or fetch more pages. For the next page, pass the previous response's `next_page` value as `page`, which is an opaque cursor.

```
GET /v1/organizations/analytics/user_usage_report?starting_at=2026-03-01T00:00:00Z&group_by[]=model&limit=200
```